**Q: What kinds of problems call for running several agents at the same time instead of one after another?**

Anthropic's March 2026 article on agent workflow patterns recommends parallel workflows when work can be divided into independent subtasks that benefit from simultaneous processing, or when multiple perspectives on the same problem are needed. It names three cases to consider. In sectioning, different agents handle different aspects, such as one processing queries while another screens for safety issues. In evaluation scenarios, each agent assesses a different quality dimension. In voting patterns, multiple agents analyze the same content and their assessments are aggregated.